**Our executive director assumes that, as Owner of our Claude Team account, I can open anyone's chats from the settings. Is that true?**

No. On Claude Team and Enterprise plans, neither Owners nor Admins can browse staff conversations in the app. A few routes do reach conversation content, and your organization decides who holds them. The one available on both plans is the organization-wide data export of all conversations, which the Primary Owner can run. An organization has one Primary Owner, usually whoever set up the account, and that role can do everything an Owner can do plus this export. When you explain this to your director, mention the export, so that nobody concludes that chats can never be reached.